The runner's pod template needs four additions when Claude Code self-hosted runners on Kubernetes run under the egress rule for the self-hosted Agent Proxy (public beta): the `egress: agent-proxy` label that the NetworkPolicy selects, DNS settings, a hosts entry for the proxy, and the `net.ipv4.ping_group_range` sysctl.

```yaml
metadata:
  labels:
    egress: agent-proxy
spec:
  dnsPolicy: None
  dnsConfig:
    nameservers: ["127.0.0.1"]
  hostAliases:
    - ip: <proxy-ip>
      hostnames: ["<proxy-host>"]
  securityContext:
    sysctls:
      - name: net.ipv4.ping_group_range
        value: "1 0"
```

The `sysctls` list goes in the same pod-level `securityContext` that holds the runner's non-root settings.